A computer science student is wiring Zoom video into a Unity capstone project for the first time. He knows the pieces involved but not which comes first, and his draft joins the call before it sets up any callbacks.

The partner-built Zoom plugin in Anthropic's knowledge-work-plugins repository includes a Video SDK Unity runbook that gives the lifecycle order:

1. Initialize the SDK client/context and register event listeners.
2. Generate or fetch the session token from the backend.
3. Join the session and establish media streams.
4. Handle participant, media and control events during the active session.

By this order, his listener registration moves to step one, ahead of both the token and the join. The runbook's decision tree lists a listener binding or ordering issue as one possible cause of stuck media state.